A `CwdChanged` hook in Claude Code reacts when a shell command in the main conversation changes the working directory. Its uses include reloading environment variables, activating a project-specific toolchain, and running setup scripts automatically. It pairs with the `FileChanged` hook event for tools like direnv, which manage the environment on a per-directory basis.